**A round trip between a Managed Agents session and your code**

Inputs go out from the session, work happens in your application, and a result comes back. The outbound half is an `agent.custom_tool_use` event, and the return half is the `user.custom_tool_result` event that you send after running a permitted call. Anthropic executes nothing in between. Once no blocking call remains unresolved, the session carries on; a session that uses async tools may remain `running` while your code works. Claude Managed Agents calls tools that follow this pattern custom tools, its client-side kind of tool.